Colleagues in Ingrid's field complain about the same software failures year after year, and she wants her product to handle the odd cases that broad tools miss. Anthropic's Founder's Playbook for AI-native startups says that externalizing domain knowledge with Claude, meaning getting it out of the founder's head and into a context Claude can use, helps encode industry-specific edge cases into a product. Its illustration comes from healthcare: a generalist AI medical billing tool breaks on 340B drug program claims, while a specialist's tool has specific logic for them. The playbook says Claude Code helps translate professionals' common frustrations into one of three things: validation logic, prompt refinements, or an MCP integration with a niche industry system that competitors haven't heard of.